While tidying a restaurant supply-ordering bot, a developer wants one function to build both kinds of reply to the agent: approvals and the output of the bot's own price lookup. The draft uses a single ID key for both. Claude Managed Agents (beta header `managed-agents-2026-04-01`) names that field differently in each event, so the function has to choose the key by event type.

A `user.custom_tool_result` event, which returns the output of a tool that the client runs, uses `custom_tool_use_id`:

```json
{"type": "user.custom_tool_result", "custom_tool_use_id": "sevt_abc123", "content": [{"type": "text", "text": "Flour is in stock."}]}
```

A `user.tool_confirmation` event, which answers a paused call, uses `tool_use_id`:

```json
{"type": "user.tool_confirmation", "tool_use_id": "sevt_abc123", "result": "allow"}
```

The confirmation keeps `tool_use_id` even when the paused event is an `agent.custom_tool_use`. Either event goes inside the `events` array POSTed to `/v1/sessions/$SESSION_ID/events`.